**How do I bolt one more custom tool onto a Managed Agents session while leaving everything else alone?**

Treat it as a read-modify-write, since `sessions.update()` in Claude Managed Agents takes each array as a full replacement:

1. Make sure the session is `idle`, interrupting it if it is `running`.
2. `GET` the session and take its current tools list.
3. Add the new tool to that list.
4. `POST` the complete list back under `agent.tools`.

Starting from the fetched list matters. The toolset's `default_config` and `configs`, plus the `permission_policy` on each custom tool, have to remain in what you send. Without them, the session's policy falls back to `always_allow` and the web tools are enabled again.